# How a commit behaves in Tres Finance

A commit is the operation that brings on-chain data into Tres Finance for onboarded wallets. In the TRES Finance plugin for Claude Code, the `tres-data-collection-commit` skill launches it with the GraphQL mutation `triggerCommit`, sent through the `execute` tool of the TRES MCP. The mutation declares two variables, `$balancesOnly: Boolean` and `$internalAccountIds: [ID]`, and asks for three fields in return: `status`, `message` and `commitId`. Four properties describe what happens once it is sent.

The first is that a commit is asynchronous. The mutation places the job in a queue and returns without blocking until completion, and the `commitId` it hands back lets the user, or another skill, check on the job later. By the skill's estimate, balances typically show up within a few minutes. Full data collection, which gathers transactions as well as balances, can run longer, depending on the length of the history and how many wallets are involved.

Second, both collection modes write data. A balances-only commit is not a read-only operation, because Tres still updates the balance snapshot for each wallet. Transaction ingestion is the only thing that mode skips.

Third, repetition is harmless. Tres uses each transaction's on-chain identifier to remove duplicates, so a commit can safely be run again on a wallet it has already covered.

Finally, the outcome need not be uniform across wallets. One commit can succeed for some of them and fail for others. The top-level `status` and `message` carry only the summary, and the deeper diagnostics are found in the TRES UI under Data Collection logs.